To have analysis code execute on your own Mac, Windows PC, or Linux computer instead of in the cloud, use Claude Science (beta) from the Claude desktop app. Add a folder to the chat and the code can read files from it and save files to it. On Macs and Windows PCs, a virtual machine is the default place the code runs, so other programs and files you never added stay apart from it, which helps protect the machine. An Enterprise organization's admin has to enable this before members can use it.